**Making a Claude Code plugin configurable, step by step**

Giving a Claude Code plugin user settings starts with deciding its fields, their types and their defaults. A template file then goes into the plugin documentation, and `.claude/*.local.md` is added to gitignore. Next, hooks and commands get parsing code, along with a quick exit that checks for the file and for the `enabled` field. The README documents the settings with a template, and users are told that changes need a Claude Code restart. These seven steps form the implementation workflow of the plugin-settings skill in the plugin-dev toolkit, anthropics/claude-plugins-official.